To read an RBAC Group from a Terraform configuration, you need only the group's ID. The ID is passed as a String in `rbac_group_id`, and nothing else is required. RBAC stands for role-based access control. The data source that takes this argument is `anthropic_beta_rbac_group`, part of the Anthropic Terraform provider, whose official source address is `anthropics/anthropic`. Anthropic currently offers that provider in public beta as pre-release software.